Two sister companies, a bakery-ordering app and a florist-ordering app, share a script that invites new developers to each company's Claude Console organization using an API key. After January 7, 2027, it kept working for the bakery, which ran it often, and stopped working for the florist.

On that date, API keys lost the ability by default to perform sensitive actions, such as inviting members, in a Claude Console organization. An access token is the credential to use instead, so the script should switch to one.

The bakery's run likely survived because Anthropic turned on a setting that lets API keys perform sensitive actions for most organizations whose keys had recently done so, to keep existing scripts working. Not every such organization got it. The bakery should ask an admin to check that setting, since it also lets API keys manage admins.